The `matter-update` skill in the claude-for-legal litigation-legal plugin walks through nine fields of a matter's `_log.yaml` row that an event might change:

```yaml
status:
stage:
risk:
materiality:
exposure_range:
next_deadline:
outside_counsel:
internal_owners:
legal_hold:
```

For `legal_hold`, the question is whether the hold was refreshed, expanded or released. Claude is told to prompt only for the fields that the event type is likely to affect.